A charity's fundraising team drafts donor letters with a tool built on the Claude API. Asked to cut spend until the end of the fiscal year, the developer puts every saving behind one switch labelled "austerity mode", planning to flip it back once new funding arrives. Reuse of the repeated prompt content sits behind that switch along with a lower effort setting.

The two do not belong together. Prompt caching is a free win, a lever that lowers what you pay without lowering output quality. Free wins are applied first, and caching in particular is meant to stay on permanently. Switching it off later would give up the saving with no quality to win back.

Effort is a tradeoff that exchanges cost for intelligence, so revisiting it is a separate decision. The developer should move caching out of the switch, enable it early and leave it running.